**Q: How much of an online store's support can Tidio's AI actually handle on its own?**

Up to 90% of customer inquiries, according to Anthropic's customer story about Tidio. Tidio is a customer service platform focused on e-commerce, and the automation comes from Lyro, its AI agent, which is powered by Claude. Lyro handles customer interactions across channels, including live chat and email. The 90% figure is an upper bound for the e-commerce businesses that use Lyro, not a typical result. It is also separate from the 71% automation rate that the same story reports for Tidio's own customer support.